After deleting a bloated session volume, a ferry operator's engineer wants the timetable assistant back. Her terminal still has API variables from earlier testing, and the stack uses an extra egress file.

For self-hosted Claude Managed Agents on Docker Compose, prepare the terminal before restarting PostgreSQL after a full disk. Unset the three Anthropic variables, or Compose hands their values to the server, which uses them for model calls. With extra Compose files, name them all in `COMPOSE_FILE`, including `docker-compose.yml` and any `docker-compose.override.yml`. Export a custom project name as `COMPOSE_PROJECT_NAME`. Then restart from the Compose directory:

```bash
unset ANTHROPIC_BASE_URL ANTHROPIC_API_KEY ANTHROPIC_AUTH_TOKEN
export COMPOSE_FILE=docker-compose.yml:docker-compose.egress.yml
docker compose restart postgres
docker compose up -d
```